`claude-sonnet-5-6` is the alias of Claude Sonnet 5.6, the highest-numbered of four Active Sonnet models on the Claude API. The others are Claude Sonnet 5.5 (`claude-sonnet-5-5`), Claude Sonnet 5 (`claude-sonnet-5`) and Claude Sonnet 4.6 (`claude-sonnet-4-6`). An alias is the recommended form of model ID. All four models have a 1M-token context window and a 128K-token max output, which this Python SDK snippet checks through the Models API:

```python
for alias in ["claude-sonnet-5-6", "claude-sonnet-5-5",
              "claude-sonnet-5", "claude-sonnet-4-6"]:
    m = client.models.retrieve(alias)
    print(m.id, m.max_input_tokens, m.max_tokens)
```